**Q: Claude Desktop crashed while a turn was running in my SSH remote session. When it starts up again, will the turn continue on its own?**

On a Linux host it can, with Claude Desktop 6.6395.0 or later. When the app launches after anything other than an ordinary quit by the user, such as a crash or an update, it can continue the turn even if nobody opens the session. Several conditions must all be met, including these:

- Claude Desktop confirms that the old Claude Code engine has ended and finds nothing that it started still running on the host.
- The session wasn't started by the host's launcher.
- The turn first stopped less than 24 hours ago, and the app has continued it fewer than three times.